**Can admins block the interactive pages Claude saves to employees' machines?**

Those pages are called live artifacts, and admins of organizations using Claude Desktop on third-party (3P) can turn them off. With live artifacts turned off, Claude stops making these interactive pages, which it otherwise saves on people's computers. The control shipped in the week of December 7–11, 2026, for organizations that don't want the pages there. Claude Desktop on 3P means that Claude runs through a provider the organization picks, like Amazon Bedrock.